After a teammate added the current time to the first line of a retail assistant's instructions, an on-call engineer notices that cache reads have collapsed, though nothing throws an error.

The authors of Anthropic's commerce agents guide (Ali Shazal and Matthew Koen, September 2, 2026) call this the most common caching mistake they see: a timestamp or the current page at the top of the system prompt, which silently breaks the cache on every request. Prompt caching reads only up to the first byte that differs from a previous request, so a changing first line leaves nothing to reuse.

Content that changes within a session is what the guide calls volatile, and it belongs at the very end of the request. The engineer can move it into a tagged block in the newest user turn or, on models that support mid-conversation system messages, into a system-role message appended to the `messages` array.